Choosing the right Claude Platform topic for an OAuth app depends on the need. Reading a user's details only at the moment they sign in with Claude (beta) calls for the ordinary sign-in flow. Billing links made by an organization fall under managing linked customers. Holding refresh tokens, diagnosing a refresh that suddenly errors, cutting off a single user, or telling a user whether their Claude account is linked all involve the lasting app-to-account record called a sign-in connection.